**A string arrived where the tool needed a number**

Your handler expects a numeric quantity, yet the tool call from the Claude API carries text. A type mismatch like this likely traces back to a schema that is ambiguous about its parameters. Check whether the schema fits strict mode's supported subset. If it fits, you can add `strict: true` to the tool definition. You can also show correctly typed sample inputs by adding `input_examples`.